**Q: New to hooks here. I want `NODE_ENV` set to production for the shell commands Claude runs in Claude Code. Where does that go?**

Write an `export` statement from a `SessionStart` hook into the file whose path is in the `CLAUDE_ENV_FILE` environment variable. That file persists variables for the shell commands Claude runs later in the session.

```bash
#!/bin/bash

if [ -n "$CLAUDE_ENV_FILE" ]; then
  echo 'export NODE_ENV=production' >> "$CLAUDE_ENV_FILE"
fi

exit 0
```

Use append (`>>`) so that variables set by other hooks are preserved. Add one `echo` line for each further variable, such as `export DEBUG_LOG=true`. A hook that runs in PowerShell doesn't have access to `CLAUDE_ENV_FILE`.